**All I did was change a skill's `display_name`, and now `terraform plan` errors out. I'm not deleting anything, so why is the Anthropic provider complaining?**

That edit is more destructive than it looks. Changing `display_name` on an `anthropic_skill` replaces the skill, which deletes all of its versions, and the Anthropic Terraform provider's `deletion_protection` argument guards against replacement as well as destruction.

While `deletion_protection` is on, the provider stops with an error instead of destroying or replacing the resource. A plan fails when it includes a configuration change that would replace a protected resource. It also fails when `terraform destroy` or a deleted resource block would destroy one, and in that case nothing is destroyed. If you do want the new `display_name`, turn protection off before you make the change.